After a reorganization, a platform engineer at a hotel-booking service took over the company's cloud setup for Claude. While rechecking a connected account, she was told that its organization is already being looked after under someone else's profile.

The exact text, shown in the Verification Portal after clicking **Refresh** on a linked cloud account, was “The Claude Platform organization on this account is already managed under another Verification Portal profile”. With this result, **Refresh** has not linked the Claude Platform organization.

Two routes apply. One is to sign in as an admin of that Claude Platform organization. The other is to contact Anthropic support at https://support.claude.com/en/articles/9015913-how-to-get-support, which suits her if she has no admin sign-in for it.

The advice to refresh again after a few minutes belongs to a different message, “No Claude Platform organization was found for this account”, when the organization was created recently.